When something odd happens in a Claude Code session, Gabriel, who maintains tooling for a news site's developers, asks people to remember which add-on touched which file. He wants a written trail.

A policy mod (a plugin that runs code inside Claude Code) listed first in managed `prependPlugins` can keep an audit log. These two JavaScript hooks go inside its `register(on)` function:

```javascript
on('tool.call', async ($, e, next) => {
  $.ui.log('audit tool.call ' + e.tool, { to: 'debug' })
  return next(e)
})
on('fs.write', async ($, e, next) => {
  $.ui.log('audit fs.write by ' + next.origin.plugin + ' ' + JSON.stringify(e.path), { to: 'debug' })
  return next(e)
})
```

They write debug-log lines such as `audit tool.call Bash` and `audit fs.write by reader "/tmp/notes.md"`, and change nothing. Because the mod runs first, the log records what was requested before any user's mod changes it. The mod's name comes first and the path is quoted, so a path that a mod picks can't pass for another field.